**Worked example: taking a Write hook from draft to release**

Suppose a developer has built a Claude Code plugin with one hook, a script that runs on PreToolUse, the event that fires before a tool executes. Following the hook-development skill from Anthropic's plugin-dev toolkit, she has written `hooks/hooks.json` this way:

```json
{
  "description": "Validation hooks for code quality",
  "hooks": {
    "PreToolUse": [
      {
        "matcher": "Write",
        "hooks": [
          {
            "type": "command",
            "command": "${CLAUDE_PLUGIN_ROOT}/hooks/validate.sh"
          }
        ]
      }
    ]
  }
}
```

Her script path begins with `${CLAUDE_PLUGIN_ROOT}` because the skill's workflow calls for that variable in all file references. Four closing steps remain.

First she runs `scripts/validate-hook-schema.sh hooks/hooks.json`. This utility validates the file's structure and syntax, which matters because invalid JSON in hooks.json causes a loading failure when Claude Code starts.

Next she uses `scripts/test-hook.sh`, the skill's tool for testing hooks with sample input before deployment. She also pipes the hook's output through `jq`, which the skill recommends for validating hook JSON output.

Third, she starts Claude Code with `claude --debug` and reads the detailed logs it produces as the hook runs.

Her last task is to document the hook in the plugin's README.

If a question comes up along the way, the skill directs her to the official hooks documentation at https://docs.claude.com/en/docs/claude-code/hooks. For examples of hooks in another plugin, it points to security-guidance in the marketplace.